**Two records at the join between sourcing and quoting**

The claude-for-manufacturing plugin, in the anthropics/claude-plugins-official repository, keeps handoff contracts: files that define the shape one skill emits and another consumes. The file `shared/contracts/supplier-bid.md`, at contract version 1, defines two such shapes, the supplier bid and the selection record. Neither is built up piece by piece; each is written whole at the moment it is emitted.

The supplier bid is the more numerous of the two. The `supplier-quote-request` skill writes one for every supplier response, at step 11, when the returned bid is ingested. Its fields mirror the mandated response format that the request package asked suppliers to follow, which is set out in the skill's `reference/bid-comparability.md`. Because of that mirroring, a conforming bid fills every field, and an off-format bid reveals precisely where it fell short.

The selection record appears once per sourcing event, at step 13, when the buyer tells the skill which bid they chose. The contract states the division of roles in one line: "The buyer decides; the skill records it." A recommendation from the skill never counts as a selection record.

Two consumers read these records. `supplier-quote-request` itself uses them at its comparison, step 12. `quote-build` uses them at the cost buildup, where the awarded bid turns into a sourced outside-processing line. The contract serves chain 5 and also any sourcing event that a quote started.

Both records stay inside the buying organization. No supplier receives anything written on them, and that includes the prices, the names of the other bidders and the ranking.